A teacher running a Claude Plays Minecraft demo wants the audience to jump into the same world as the bot, but many of them have no Microsoft account. While reading the server's settings file he also sees a line that turns authentication off, and he considers changing it.

That line should stay. The Agent Battle bot server in anthropics/cwc-workshops relies on this setting in `server/server.properties`:

```
online-mode=false
```

Its README calls the setting "load-bearing". It removes the Mojang authentication requirement, so audience members can join with any username and no Microsoft account. This fits the purpose of the bot server, which is open-source so that audience members can join the same server during demos. The `server/` directory is created on first run, when `server.sh` downloads and launches the Minecraft server in offline mode.